Half of a Claude application's requests finish faster than the middle one and half finish slower; that middle request is the median, written p50. One request in ten falls in the slow group marked by p90, and one in a hundred falls in the slowest group marked by p99. Latency optimization with `/claude-api latency-optimize` starts from p50 with no target, and departs from that when slow outliers, a deadline or a target have been raised.